**Two ways to split a build: Medkit and Wrench Board compared**

The first- and second-place winners of Anthropic's Built with Opus 4.7 hackathon both broke their projects into four parts and worked in parallel, but they organized the work differently. Medkit, by Bedirhan Keskin, trains junior doctors on simulated patients. Wrench Board, by Alexis Chapellier, helps independent technicians diagnose electronics faults.

| | Medkit | Wrench Board |
|---|---|---|
| The four parts | Voice engine, content generation, 3D game layer, core app | Design, schematic ingestion, boardview, diagnostic agent |
| Tools for the build | Four separate Claude Code sessions | Claude Design for the prototype, then Claude Code's multi-agent mode |
| Parallel work | All four sessions progressing at once, each context kept clean | Five or six agents at once during debugging, one dedicated agent per domain |
| Working habit | "Talk, don't type": almost entirely by voice | A spec and then a plan for each part, with benchmarking at every step |

Chapellier relies on Superpowers, a skills framework integrated into Claude that structures the brainstorm-then-plan steps, and he sometimes runs brainstorms in parallel. His projects begin in Claude Design and move to Claude Code through the built-in button that shares the project directly. He advised other builders to go deep in the brainstorm and to push back on the model. By his account, Claude said several times during the hackathon that something would not fit in the time available, when in reality he had plenty of time.

Wrench Board also rested on one particular bet: that Claude Opus 4.7's new ability to understand visual schematics would hold up. Chapellier said the confirmation came when he asked the model to trace a power path on a motherboard and saw arrows, components and names appear on the boardview step by step.